**Where do the tokens end up after someone completes the AWS sign-in in Claude Desktop on 3P? Are they encrypted?**

Yes, they are encrypted. After in-app AWS sign-in succeeds in a Claude Desktop on 3P deployment that uses Amazon Bedrock, the app stores two tokens from IAM Identity Center: the access token and the refresh token. Both are encrypted with the operating system's secure storage, which is Keychain on macOS and DPAPI on Windows. The app then dismisses the **Sign in with AWS** page. In-app AWS sign-in is the mode that turns on when all four `inferenceBedrockSso*` keys are set.